**Small Business plugin, proposal-builder skill: what happens when my notes are missing details?**

The proposal-builder skill in Anthropic's Small Business plugin tells Claude to extract whatever the scrappy notes contain, then list what is missing as direct questions. The list is limited to the smallest set that would let the price be real. The skill's example reads:

```
Enough here to draft the shape of it. Three things I need before the number
means anything:
  - Square footage of the space
  - Is the existing ductwork staying?
  - Any deadline you know about?
```

The guidance is "Three questions, not a form." The stated reason is that the owner is answering on a phone.